A site reliability engineer at an online school works in a Google project and needs to read an agent's configuration. She has a project name, a workspace ID and a signed-in `gcloud` tool, but she cannot tell where the workspace ID belongs in the request.

On Google Cloud (Anthropic managed), the beta Managed Agents endpoint Get Agent takes the workspace ID as part of the URL path, after `locations/global/workspaces/` and before `/invoke/v1/agents/`:

```bash
curl https://claude.googleapis.com/v1/projects/$ANTHROPIC_GOOGLE_CLOUD_PROJECT/locations/global/workspaces/$ANTHROPIC_GOOGLE_CLOUD_WORKSPACE_ID/invoke/v1/agents/$AGENT_ID \
    -H 'anthropic-version: 2026-10-21' \
    -H 'anthropic-beta: managed-agents-2026-04-01' \
    -H "Authorization: Bearer $(gcloud auth application-default print-access-token)"
```

The project is also in the path, right after `/v1/projects/`. Authentication is a bearer token printed by `gcloud auth application-default print-access-token`. This call sends no `anthropic-workspace-id` header, unlike the Claude Platform on AWS example, which passes the workspace that way.